A book-club app greets members with "Welcome back" followed by an email address, which looks cold. The developer wants to show names, and members log in with their Claude accounts.

In Sign in with Claude, a beta service, the `scope` parameter of the authorization URL lists what the app asks the user to share. Her app currently requests `openid email`, which covers the user's identity and email address. On the approval page these appear as **Confirm your identity** and **Share your email address**. Getting the name takes one more scope, `profile`. In the Python dictionary of query parameters, the entry becomes:

```python
params = {"scope": "openid email profile"}
```

That entry sits alongside the client ID, redirect URI and other authorization parameters. With these scopes, the approval page doesn't ask the member for an organization.